Investigators normally read a Transcript to see what was flagged in a Safety Case, but one kind of message in the Enterprise Frontier Safeguards beta sends them to a list of events. Its Transcript contains no prompt or response, and a session ID stands in for them. That ID is in the Transcript file and is also available by reading the message through the Safety Cases API. A Developer API key able to view sessions in the case's workspace then lists the session's events and, if threads exist, each thread's events. Such messages come from Claude Managed Agents.